`strict: true`, set on a tool definition in the Claude API, turns on strict tool use. The API takes that tool's `input_schema` and compiles it into a grammar so that Claude's arguments follow the JSON Schema. The compilation runs through the same grammar pipeline that serves structured outputs. In this Python tool definition, the object under `input_schema` is the part that gets compiled:

```python
{
    "name": "search_hotels",
    "strict": True,
    "input_schema": {
        "type": "object",
        "properties": {
            "city": {"type": "string"},
            "check_in": {"type": "string", "format": "date"},
            "guests": {"type": "integer", "enum": [1, 2, 3, 4]},
        },
        "required": ["city", "check_in"],
        "additionalProperties": False,
    },
}
```